The `IncreaseRequestApproveResponse` object in the Claude API has five nullable fields. `resolution` is `null` while the spend limit increase request is pending. `resolved_at`, a string in date-time format, can be `null` as well, and so can `resolved_by`, `spend_limit` and `spend_summary`.

```
resolution: SpendLimitIncreaseRequestResolution or null
resolved_at: string or null
resolved_by: SpendLimitIncreaseRequestResolvedBy or null
spend_limit: SpendLimit or null
spend_summary: SpendSummary or null
```